The Sumo Logic plugin for Claude works with detection rules as part of Cloud SIEM, its security capability. It can both query rules and create them, and it covers two kinds: match rules and threshold rules. Four tools under the `rules` prefix do this, the first two for querying and the last two for creating:

```
rules___getRule
rules___getRules
rules___createTemplatedMatchRule
rules___createThresholdRule
```